A consultant at an architecture firm built a handy estimating extension for Claude, and colleagues now rely on it. A developer spots a typo, tries to push a fixed build by script and receives `403`.

The status comes from ownership. In the Claude Enterprise Plugins API, a plugin whose `owner.type` is `user` sits in one member's personal marketplace, a container that member owns. The API can read such a plugin's details and download its files, and it can delete the plugin when the marketplace is `manual` (upload-based). Uploading a version or choosing the served version, the one members receive, returns `403`.

The fix has to go through the consultant. Only the owner picks the served version and manages shares, the records of who can use the plugin, and both happen in claude.ai. The developer can view shares read-only at `GET /v1/organizations/plugins/{plugin_id}/shares`.